**Arguments of `anthropic_federation_issuers`**

The `anthropic_federation_issuers` data source in the Anthropic Terraform provider accepts two arguments, both optional. `include_archived` is a Boolean that includes archived resources in the results, and it defaults to false. `max_items` is a Number that sets the maximum number of items to fetch. When `max_items` is unset or 0, all items are fetched.

```hcl
data "anthropic_federation_issuers" "example" {
  include_archived = true
  max_items        = 10
}
```